Settings read from a configuration file may have names that nobody can list while writing a Claude structured outputs schema. An open map will not capture them, as `additionalProperties` must be `false`. Each setting instead becomes one element of a list, holding its name in `key` and its content in `value`. Every element follows this object schema:

```json
{
  "type": "object",
  "properties": {
    "key": { "type": "string" },
    "value": { "type": "string" }
  },
  "required": ["key", "value"],
  "additionalProperties": false
}
```

That object goes under `items` in a schema with `"type": "array"`.